**Q: I'm new to MCP auth. What threat is the issuer check actually for, and where can I read its security analysis?**

It defends against OAuth mix-up attacks, in which an attacker causes a client to associate an authorization response with the wrong authorization server. That can lead to token leakage or privilege escalation. SEP-2468, the Model Context Protocol (MCP) proposal created 2026-03-25, mitigates this with the `iss` (issuer) parameter, which binds each response to a specific authorization server. For the security considerations of the mechanism itself, read [RFC 9207 Section 4](https://datatracker.ietf.org/doc/html/rfc9207#section-4). The SEP also points to the MCP security best practices. As a Final SEP it records the accepted design, while the current MCP specification has the authoritative requirements.